**An error-free response does not prove history is unedited**

An app that rewrites earlier turns may see neither a 400 nor any dropped thinking blocks if it never sets the field that takes `drop_block` or `error`. The outcome depends on the model. Claude Fable 5.2, Claude Mythos 5.2 and the 5.6 models still return the 400 when only the beta header is sent, and so does Claude Mythos 5.1 on the Claude API, Vertex and Foundry. What separates these models from the rest is default enforcement of the preserved-thinking check, which binds thinking blocks to their preceding conversation.